**Half of our Ruby codebase uses the Anthropic SDK and the older half calls the Claude API through a generic HTTP client. Is the trick for joining API spans to our OpenTelemetry traces the same in both?**

There are two techniques, and the choice depends on whether the Anthropic SDK makes the request.

Where the SDK is in use, call it from inside one of your own spans. Your span then contains the SDK span, which contains the API span:

```ruby
tracer.in_span("summarize_issues") do
  # ... Anthropic SDK call ...
end
```

Where requests go out over raw HTTP or another client, inject the active span's trace context into the request headers yourself:

```ruby
OpenTelemetry::Trace::Propagation::TraceContext.text_map_propagator.inject(headers)
```

In these snippets, `tracer` is your application's OpenTelemetry tracer, and `headers` holds the headers of the outgoing Claude API request.